**Q: I remember Claude Code always sending Anthropic model IDs after you sign in to a Claude apps gateway. Now I see a provider-style ID in a request. Is that a bug?**

No, the default changed. Before Claude Code v2.1.354, a session signed in to a Claude apps gateway (Anthropic's self-hosted gateway) sent Anthropic model IDs by default, such as `claude-opus-4-8`. From v2.1.354, Anthropic IDs remain the default with one exception: when the gateway lists a model only by its provider's ID, Claude Code sends that provider ID for the model. If a provider-style ID shows up in a request, check how the gateway lists that model and which Claude Code version the developer runs.